Is a score shift of a few tasks a real effect or ordinary variation? A single starting run cannot say. When Anthropic measured cost searches on tau2-bench retail with earlier Claude models, the same configuration run again landed several tasks away. An automated search therefore needs a noise bar for deciding which changes to adopt. For `/claude-api hillclimb`, the Claude API skill's search command in Claude Code, that bar comes from repeating the baseline before anything is changed.